`--exec-path` and the `command` lifecycle hook are two ways to run your own launch script in place of the built-in child spawn on a Claude Code self-hosted runner. Self-hosted environments are in public beta on Team and Enterprise plans. The `command` hook fits a setup that keeps all customization in one hooks directory, and `--exec-path` fits a wrapper script stored somewhere else. When both are present, the flag takes precedence and the runner ignores the `command` hook. This command, with `<writable-dir>` replaced, uses the flag:

```bash
claude self-hosted-runner --environment-secret-file /etc/claude/environment-secret --base-dir '<writable-dir>' --exec-path /etc/claude/session-wrapper.sh
```